**I assumed the token counts on `anthropic.messages.create` cover every model run anywhere below it in the trace. Correct?**

Not quite. In OpenTelemetry traces from the Claude API, each `anthropic.model_request` span, which represents one run of a model, carries the token usage attributes. An API request's span such as `anthropic.messages.create` has them too, but there they add up only the model requests that sit directly under that span. A model request nested deeper, for example one whose parent is a tool span because the advisor tool called a model on the Messages API, is outside that total. Its usage is on its own `anthropic.model_request` span.